**Q: If a state has zero weather alerts, shouldn't my MCP tool flag that as an error? It came back with nothing, after all.**

The `get_alerts` tool in the Model Context Protocol (MCP) tutorial's Go weather server doesn't. An empty list from a successful request is a normal result, so the handler returns "No active alerts for this state." and leaves the `IsError` field of `mcp.CallToolResult` unset. It sets `IsError: true` when the fetch itself fails:

```go
if err != nil {
	return &mcp.CallToolResult{
		Content: []mcp.Content{
			&mcp.TextContent{Text: "Unable to fetch alerts."},
		},
		IsError: true,
	}, nil, nil
}

if len(alertsData.Features) == 0 {
	return &mcp.CallToolResult{
		Content: []mcp.Content{
			&mcp.TextContent{Text: "No active alerts for this state."},
		},
	}, nil, nil
}
```

In both branches of this MCP Go SDK handler, the Go `error` return value is `nil`.